**What does a CLAUDE.md actually look like? Sections?**

Anthropic's guide to CLAUDE.md, the project-context file for Claude Code, includes a sample written in Markdown for a made-up API project. Its headings run in this order:

```markdown
# Project Context

## About This Project

## Key Directories

## Standards

## Common Commands

## Notes
```

Under Project Context, the sample gives general instructions such as prioritizing readability over cleverness. About This Project names the stack, Key Directories lists folders with short descriptions, Standards covers typing, testing and style rules, Common Commands shows how to start the dev server and run tests, and Notes holds project-specific details. The layout is only an example, since the file has no required format.